The claude-api skill offers three related workflows for projects that call the Claude API, each with its own reach. `prompt-audit` examines the prompt surface alone: prompts, skills and tool descriptions. `cost-optimize` is the holistic pass for reducing spend, and it runs that same audit as one sub-lever of input hygiene. `latency-optimize` is the sibling of `cost-optimize` and is the one to use when response time, and not spend, is the constraint.